**`attributionProjectPolicy` in Claude Code**

`attributionProjectPolicy` sets an organization's default claude.ai Project for Claude Code usage reports. It is a managed setting, requires v2.1.305 or later, and has no default value. The key takes an object whose one field, `default`, is a string with the Project's UUID or ID.

```json
{
  "attributionProjectPolicy": {
    "default": "0189c4f2-7d3a-7b1e-9c5d-2f6a8b0e1d34"
  }
}
```

Claude Code sends this Project under the same conditions as `attributionProject`, unless an earlier source has a valid value.